**Q: To let a Claude Managed Agent query MongoDB Atlas, I have to put my database credential in the agent's sandbox, right?**

No. In the Claude Cookbook's MongoDB Atlas fraud-review agent, the data tools are custom tools serviced by host-side handlers: Python functions that run `pymongo` in your application's own process. The agent emits an `agent.custom_tool_use` event, the session pauses at `requires_action`, your loop looks up the handler by tool name and runs it, and the result goes back as a `user.custom_tool_result` event. The MongoDB credential never leaves that process, so it enters neither the agent's context nor its sandbox. One entry of the handler map looks like this, where `coll` is the collection and `tool_get_transaction` is a cookbook helper:

```python
HANDLERS = {
    "get_transaction": lambda inp: tool_get_transaction(coll, inp["transaction_id"]),
}
```